**Comparison: Claude in the Core LaunchNotes Product and in Graph**

LaunchNotes, a software company profiled in an Anthropic case study, uses Claude in Amazon Bedrock in two products. The role that Claude plays differs between them.

| | Core LaunchNotes product | Graph |
|---|---|---|
| Kind of product | Product management and announcements platform | Developer productivity solution for engineering teams |
| Role of Claude | Powers three announcement features | Manages data pipelines |
| Example inputs | PRDs, tech specs, Jira epics and issues, Loom videos | Linear and GitHub data for a sprint analysis |

In the core product, the work centers on announcements. An embedded AI writing assistant converts any PRD (product requirements document) or tech spec into a marketing-grade announcement in seconds. The direct Jira integration automates announcement creation from any epic or set of issues. Loom video transcription and announcement synthesis is the third feature.

Graph centers on engineering data. CEO Tyler Davis described it as an ETL (extract, transform, load) platform in which Claude manages the pipelines. When an engineering manager asks for sprint analysis, for example, Graph builds a pipeline that pulls data from Linear and GitHub, processes it, and delivers results. The case study reports that teams using Graph identified incidents up to 5x faster, a figure for site reliability engineering (SRE) teams, and cut stand-up meeting time by 50% with personalized, automated updates.

Both products reach Claude through Amazon Bedrock. Davis said that what LaunchNotes values most about Bedrock is straightforward access to Anthropic's foundational models while customers' data stays within LaunchNotes' control. He said this lets the team focus on user experience while data privacy and security remain sound.